A procurement lead at an engineering consultancy has already signed with a security vendor that inspects text sent to AI tools. Now that the firm uses Claude Enterprise, he wants to know whether the vendor's system can decide on a prompt ahead of time, before the model begins working on it.

Inference hooks in Claude Enterprise do this. A hook sends each governed prompt to an AI security server and then waits. The server returns one of two verdicts, allow or deny, and inference, meaning the model's processing of the prompt, does not start until the verdict arrives. Either the organization itself or its security vendor runs that server, so the consultancy can use the vendor's server or operate one of its own. The check applies to the prompts that the hook governs.